Rules in CLAUDE.md, the guidance file Claude Code loads at launch, should be specific and checkable. Most rules fail because they are vague, and if you cannot check whether a rule was followed, Claude cannot check it either. Compare two versions:

- Vague: "Follow best practices for API routes."
- Specific: "Put new API routes in src/api/handlers, one per file."

The specific version is explicit, so a look at the result shows right away whether the work was done correctly.